**"Start chat" in Claude Docs and Claude Sheets**

"Start chat" is a button at the top of a doc made with Claude Docs or a sheet made with Claude Sheets. A person who was invited to that doc or sheet by email (a beta feature) clicks it to ask Claude to work on the content with them. After a chat has been started, the button's label changes to "Chat." Claude Mobile doesn't show the button for sheets, so an invited person has to open a sheet in a browser to use it.